A support engineer at a legal-drafting software company gets a ticket from a customer whose account details look wrong. She has the customer's profile ID from her company's records and wants to see what the Claude API actually holds for that one customer before she replies.

The Claude API's Get User Profile endpoint fits this job. A user profile is a record of an entity that a platform serves through the API, such as an end-user of its product. The endpoint reads a single profile by its ID so that the stored details can be checked:

```
GET /v1/user_profiles/{user_profile_id}
```

She replaces `{user_profile_id}` with the customer's ID and sends a GET request. The response is a `UserProfile` object holding the details stored for that profile.